No-project cost is spend that the Usage and Cost Analytics API lists with a `null` project in reports by project and project tag (beta, Claude Enterprise). Examples include part of the cost of each claude.ai Research run and most usage from before reporting by project was available to your organization. A chargeback, meaning a process that bills costs back to cost centers or other codes, needs a plan for this amount before it relies on the reports.